An ask callback that means to refuse a host can accidentally permit it on an older Anthropic Sandbox Runtime release. The filter there treated any truthy value (`1`, a string, any object) as permission, so `{ allow: false, reason }` let the connection through. Starting with the first release after 0.0.79, truthy values other than `true` deny. Code that may run on either side of that change should send the object only when supported and use bare `false` otherwise; the property to test is `SandboxManager.askCallbackDenyReason`.

```typescript
await SandboxManager.initialize(config, async ({ host, port }) => {
  if (await userApproves(host, port)) return true
  return SandboxManager.askCallbackDenyReason
    ? { allow: false as const, reason: `${host} was not approved for this session` }
    : false
})
```